Web fetch on Microsoft Foundry depends on who hosts the Claude deployment. Deployments hosted on Azure support only the basic version of the tool, `web_fetch_20250910`, which retrieves webpages and PDFs but has no dynamic filtering, response inclusion or cache bypass. Deployments hosted on Anthropic support all versions of the web fetch tool, from `web_fetch_20250910` through the latest, `web_fetch_20260318`.